**Q: I came across "Claude plays Minecraft" in one of Anthropic's GitHub repositories. What is it, and is anyone looking after the code?**

That is Agent Battle, a 45-minute hands-on workshop on Claude Managed Agents. It lives in the `agent-battle` directory of `anthropics/cwc-workshops`, the repository that holds materials from Anthropic-run Code with Claude workshops. You can get it like this:

```bash
git clone https://github.com/anthropics/cwc-workshops
cd cwc-workshops/agent-battle
```

Nobody is maintaining it. The README labels Agent Battle a workshop demo that is not maintained and does not accept contributions. Security issues should be reported to security@anthropic.com, but Anthropic does not commit to fixes or timelines for them.